A VP of engineering facing a backlog his team will never clear asks a prospective consultancy which tools its engineers would actually use, and whether his developers could get the same ones. For Caylent's ACE (Anthropic Consulting and Engineering) practice, Anthropic's case study answers both. Every stage of an ACE engagement runs on Claude Code, which is also the primary development environment for Caylent's own engineers. DevBench, the internal harness Caylent built for large engineering backlogs, is now available to ACE customers. According to the case study, DevBench compresses hundreds of hours of effort into 10 to 20. It began as an internal tool, in keeping with the Caylent team's statement: "We became our own first customer before we built anything for anyone else."